**Why a connector tool asks every time in Claude Code**

When a tool asks for permission each time it's used in Claude Code, two conditions together can explain it: the tool comes from a claude.ai connector that the organization limits, and the tool has no setting of its own. Tools that match both started asking before every use on December 9, 2026, with Claude Code 2.1.341.